A few dozen entries, one for each business domain, direct the agent to the right reference material in Anthropic's warehouse analytics skill template, a set of instructions for querying a data warehouse published on June 3, 2026. Every entry links its domain to a Markdown file following the pattern `references/[domain].md`. Beyond that link, an entry can say what kinds of questions the domain serves under "Use for", name tables under "Key tables", and point under "Dashboards" to a JSON catalog following the pattern `references/[domain]_dashboards.json`. The template calls this list Knowledge Base Navigation and places it in Part 3.